Some entries in a case timeline trace back to a retrieved document and some don't, and each kind is labeled. The untraceable ones are marked inline as `[user provided]` when the user stated the fact during the session, or else as `[web search — verify]` or `[model knowledge — verify]`. The document-backed ones show their origin in the Sources column as a file path, a Bates number, an MCP connector or a declared document-storage source. This scheme covers every entry produced by `/chronology`, a skill in the litigation-legal plugin that Anthropic publishes in anthropics/claude-for-legal.